**Judging a limit before relying on it**

A stop that fires on a long Claude API task costs an answer, so a limit's effect is worth knowing in advance. Timing one request won't show it; the measurement that fits a limit is a count on recorded runs. A related case is a change whose effect depends on how traffic is shaped over time. There the evidence sits in the application's request history, and the route to use is the logs.